**If hosts start accepting user files for MCP servers, who decides what validation they need to do?**

The Model Context Protocol (MCP) File Uploads Working Group works on this together with the Security Interest Group (Security IG). Their coordination concerns host-side validation requirements for file content that users supply. For general upload hygiene, SEP-2356 references OWASP ASVS V5. SEP-2356 is the "Declarative file inputs" proposal that anchors the working group's design, and it was listed as a draft when the charter was last changed on 2026-10-21. Host-side handling requirements are also a named part of the specification work that the File Uploads Working Group has in scope.